To learn whether junior, mid and senior developers use Claude Code differently, a team can compare those experience categories against tool acceptance rates, meaning accepted code edit decisions divided by all such decisions for each developer. Progression during onboarding can then be followed with a 90-day time series grouped by experience level, written as `timeSeriesAnalysis(acceptanceRates, timeWindow=90d, groupBy=experienceLevel)`. The method depends on one assumption, that the organization's analytics platform holds developer tenure data. It is suggested in pseudocode by Kashyap Coimbatore Murali's Claude Code ROI guide, found in Anthropic's claude-code-monitoring-guide repository.